A director at an investment firm has one AI agent running successfully on a narrow task. Her deal team now wants help with a thorough review of an acquisition target, a complex job with many different kinds of work inside it. She wonders what design fits a problem of that size.

Anthropic's financial services guide to building autonomous AI agents offers multi-agent orchestration as the way to scale up. According to the guide, this pattern enables sophisticated workflows in which specialized agents collaborate to solve complex financial problems. It gives two examples: comprehensive due diligence and multi-asset portfolio optimization. The deal team's review matches the first. For an institution implementing Claude in Bedrock, this means moving from the single-agent deployment model, which focuses on one specific use case, to several specialized agents working together on the larger problem.